# Glossary: reading a Claude API response when refusal fallbacks are enabled

These terms apply to Messages API requests for Claude Fable 5.2 (`claude-fable-5-2`) that use the beta `fallbacks` parameter.

**Refusal.** A decline by the safety classifiers on Claude Fable 5.2. It arrives with HTTP status 200 and `stop_reason: "refusal"`. A request that did not opt in to `fallbacks` ends at that point.

**Chain.** The requested model together with its fallback. Because a fallback model is able to refuse too, a final `stop_reason` of `"refusal"` tells you the whole chain refused.

**`model`.** The response field that names whichever model produced the message.

**`fallback` block.** An entry in `content` with `type` equal to `fallback`, marking a switch point. There is one for each model that ran and declined during the turn. Its `from.model` is the model that declined, and its `to.model` is the one that continued.

**Sticky turn.** A turn that carries no `fallback` block even though a fallback model may have served it. For this reason, an absence of blocks does not prove that Claude Fable 5.2 answered.

**`fallback_message`.** A type of entry in `usage.iterations`, and the signal that covers sticky turns. A fallback model served the turn when such an entry exists and `stop_reason` is anything other than `"refusal"`. With the JSON response stored in a shell variable named `response`, this jq command tests the first condition:

```bash
echo "$response" | jq -e '[.usage.iterations[]? | select(.type == "fallback_message")] | length > 0'
```